**Q: Time to generate a 5-slide deck with Claude's pptx skill?**

Expect 1-2 minutes. That is the generation time the Claude Cookbook notebook "Claude Skills for financial applications" gives for its investment committee presentation, which is built with Anthropic's PowerPoint skill (`pptx`) from Python. The notebook is configured for `claude-sonnet-5-5` and requires Anthropic SDK 2.0.0 or later.

The deck behind that estimate has five slides: a title slide, a portfolio performance summary, sector allocation, risk analysis and recommendations. It includes a bar chart of the top 5 holdings and a pie chart of sector allocation. The notebook prints the estimate before making the request:

```python
print("Creating investment committee presentation...")
```

That line is followed by a message reading "Generation time: 1-2 minutes".